On Omar's team, "yellow" has a specific meaning that everyone on the forecast call knows. When he first asked Claude Cowork to rate his renewing accounts, the colors didn't line up with that shared vocabulary, and he kept re-explaining his rules and his list of promises made by executives.

A Cowork project addresses both problems. Omar creates a project from his renewal folder, the working folder that holds his renewal files. The project keeps his scoring rubric and exec-commitment tracker attached.

He then drops his team's red/yellow/green definitions into the project. With those in place, the scores in his renewal risk audit match how the forecast call already talks, so a yellow from Cowork means the same thing as a yellow from a colleague.